**`block.type == "tool_use"` as the trigger for running tools**

`tool_use` is the type of content block in which Claude asks for a tool call in a Messages API response. A hand-written Python loop should run tools whenever such blocks are present, without consulting `stop_reason` for that decision. The Claude Cookbook's manual zoom-tool loop works this way because a turn can emit a complete call and then reach the token cap. Keying on the blocks means that call still receives its tool result.

```python
tool_calls = [block for block in response.content if block.type == "tool_use"]
if tool_calls:
    messages.append({"role": "assistant", "content": response.content})
```